The breakpoint limit in Claude prompt caching is 4 per prompt, where a breakpoint is a block marked with `cache_control`. Using all 4 is optional. A lone breakpoint at the end of the static content is often sufficient, since automatic prefix checking finds the longest prefix that an earlier request already wrote to the cache. That search can only match entries from prior writes, and it covers no more than 20 positions per breakpoint. If automatic caching (a top-level `cache_control` field) is also used, it occupies one of the 4 slots.